A district data analyst spends long afternoons merging spreadsheets by hand, and by the time a worrying trend shows up, the child in question has already fallen behind. She asks what an AI integration would change. Anthropic's case study on Panorama, which uses Claude in Amazon Bedrock for K-12 schools, says the integration lets districts do three things: identify patterns across previously disconnected information, detect at-risk students earlier, and develop tailored support strategies. It also addresses the analyst's hours. According to the case study, Claude streamlines educators' work by automatically generating insights that would otherwise require hours of manual analysis, instead of burdening them with another technology.